`ANTHROPIC_API_BASE`, `ANTHROPIC_VERSION` and `REQUEST_TIMEOUT` configure the direct Messages API calls in the Rust MCP (Model Context Protocol) client tutorial, docs version 2026-07-28. The first holds the base URL, the second holds the API version, and the third is a 120-second timeout that applies to each request sent to the Messages API.

```rust
const ANTHROPIC_API_BASE: &str = "https://api.anthropic.com";
const ANTHROPIC_VERSION: &str = "2023-06-01";
const REQUEST_TIMEOUT: Duration = Duration::from_secs(120);
```